Keeping autonomous systems strictly inside their authorized business boundaries is the goal of one capability in Cyera's Claude Marketplace listing. Cyera says it reaches that goal through classification, which it describes as industry-leading, and by anchoring its product in the data itself. The product anchored this way is Cyera Agent Guardian.